Streaming responses, passing back the `usage` object from the provider, and relaying errors without altering them are the three gateway behaviors that Claude Desktop depends on when it summarizes a long conversation to stay within the context window. An administrator who routes Claude Desktop sessions through an LLM gateway needs all three in place, because together they are the gateway requirements for compaction.